A physician-investigator has finished the background research and the first six sections of a drug study plan with Claude when he is called to the ward. He closes the session and does not return until the next day, worried that the work is gone.

The clinical-trial-protocol skill in Anthropic's `anthropics/healthcare` repository is designed to survive this kind of interruption. It saves all progress in waypoint files, which are JSON and markdown files kept in a `waypoints/` directory. To continue, he restarts the skill, which he can do at any time. The workflow detects which steps are already complete and resumes from the next one, so he picks up with the intervention sections. The skill's instructions describe the result of a user interruption as "No data loss".